**Our production policy is to avoid beta features. Does that rule out 128k-token responses from Claude in our C# app?**

It doesn't, provided you use a Claude 4+ model. On Claude 4+ models, 128k output is a native capability. Your code needs no `output-128k-*` beta header, and it doesn't need the beta namespace (`client.Beta.Messages` and the `Anthropic.Models.Beta.Messages` types) either.

In the Anthropic C# SDK, stay on the regular `client.Messages` path with the types from `Anthropic.Models.Messages`, and raise the output limit:

```csharp
MaxTokens = 128000,
```

Send a request of that size through the streaming path.